**Letting Claude run npm and git commands without asking**

Suppose a workflow needs Claude to run npm and git commands with no approval step in between. Those Bash commands can be allowed individually by listing them in the workflow file:

```yaml
claude_args: |
  --allowedTools "Bash(npm:*),Bash(git:*)"
```

The list is the value of the `--allowedTools` flag, and the flag reaches Claude through `claude_args`, an input of Claude Code Action, the GitHub action `anthropics/claude-code-action`.